Before writing any code, a freelance developer hired by a yoga studio wants to know what access he must arrange so that his program can book the studio's online classes on its own. He would like to send the owner a single, complete request.

The Meeting Automation guide in the Zoom plugin, a partner-built Claude plugin in Anthropic's knowledge-work-plugins repository, lists two prerequisites for automating meetings through the Zoom REST API. The first is an app for authorization, which can be either a Server-to-Server OAuth app or an OAuth app. The second is the `meeting:write` scope, the permission the guide names for this work.

His request to the owner therefore covers one of those two app types together with `meeting:write`. The guide's API examples then send an access token in a header:

```
Authorization: Bearer {accessToken}
```